**`get_current_datetime_schema`**

`get_current_datetime_schema` is an example Claude tool schema written as a Python dictionary. It describes the `get_current_datetime` function to Claude through the three parts of a tool specification: `name`, `description` and `input_schema`. The tool returns the current date and time, formatted according to its one argument, the string `date_format`.

```python
get_current_datetime_schema = {
    "name": "get_current_datetime",
    "description": "Returns the current date and time formatted according to the specified format",
    "input_schema": {
        "type": "object",
        "properties": {
            "date_format": {
                "type": "string",
                "description": "A string specifying the format of the returned datetime. Uses Python's strftime format codes.",
                "default": "%Y-%m-%d %H:%M:%S"
            }
        },
        "required": []
    }
}
```